An Owner or Primary Owner on Claude Enterprise can configure the organization's own key for encrypting certain data at rest. On Claude Models on Google Cloud (Anthropic managed), the same job needs Claude Admin (`roles/claude.admin`). Claude Platform on AWS asks for Admin, and Claude Platform asks for Organization Admin. These are the roles required to set up customer-managed encryption keys (CMEK).